Dreams in Claude Managed Agents support thirteen models during the research preview on the Claude API. A dream is an asynchronous job that rebuilds a memory store using past session transcripts, run by the model you choose. The supported models are:

- Claude Fable 5.2, Claude Fable 5.1 and Claude Fable 5
- Claude Opus 5.6, Claude Opus 5.5, Claude Opus 5, Claude Opus 4.8 and Claude Opus 4.7
- Claude Sonnet 5.6, Claude Sonnet 5.5, Claude Sonnet 5 and Claude Sonnet 4.6
- Claude Haiku 5.5